The `/brand-voice:generate-guidelines` command of Tribe AI's Brand Voice plugin for Claude Cowork builds brand voice guidelines from documents and transcripts, among other inputs. It supports five document formats: PDF, PowerPoint, Word, Markdown and plain text. It supports four transcript sources: Gong and Granola, both through MCP (Model Context Protocol), along with Notion meeting notes and manual uploads.